Lucia teaches probability and has written the HTML for a dice display, but the `roll_dice` tool on her JavaScript MCP server knows nothing about it. She needs the tool and the page tied together.

This is the linking step of an MCP App, interactive UI that an MCP server renders inside a Claude conversation. With the MCP Apps SDK she makes three changes: replace `server.registerTool(` with `registerAppTool(server,`, add the UI's `ui://` URI under `_meta.ui.resourceUri`, and return a `structuredContent` object for the page to read.

```js
import { registerAppTool } from '@modelcontextprotocol/ext-apps/server';
import { z } from 'zod';
const DICE_UI = 'ui://quickstart/dice';

registerAppTool(
  server,
  'roll_dice',
  {
    title: 'Roll dice',
    description: 'Roll `count` dice with `sides` sides each. Returns each roll and the total.',
    inputSchema: {
      sides: z.number().int().min(2).max(100),
      count: z.number().int().min(1).max(10).default(1),
    },
    _meta: { ui: { resourceUri: DICE_UI } },
  },
  async ({ sides, count }) => {
    const rolls = Array.from({ length: count }, () => 1 + Math.floor(Math.random() * sides));
    const total = rolls.reduce((a, b) => a + b, 0);
    return {
      content: [{ type: 'text', text: `Rolled ${count}d${sides}: [${rolls.join(', ')}] total=${total}` }],
      structuredContent: { sides, count, rolls, total },
    };
  },
);
```

She also registers the resource at that URI with `registerAppResource`.